**Q: The agent called my custom tool and my code ran it. Which Managed Agents event carries the output, and how is it tied to the call?**

The client sends a `user.custom_tool_result` event. In Managed Agents sessions (beta, Claude API), its `custom_tool_use_id` is the `id` of the `agent.custom_tool_use` event that the result corresponds to. The optional `is_error` boolean says whether the execution resulted in an error.

```json
{
  "type": "user.custom_tool_result",
  "custom_tool_use_id": "<id of the agent.custom_tool_use event>",
  "is_error": true
}
```

The same ID can also appear in a `session.status_idle` event's `stop_reason.event_ids`, but that idle event can come much later, or never. The tool's output goes in the optional `content` array.